An as-of date, or a note that a total is an estimate, remains attached to its figure when Claude returns data from CAISey, the assistant of CAIS. Statements on how the information may be used are dropped from the returned result entirely, since they are not fields; examples are a line saying the answer is not advice or that it is for the advisor's evaluation. Anthropic's Claude for Financial Advisors plugin draws this line in `ask-caisey.md`.